**Filtering Claude Enterprise usage or cost to specific users**

To report on a chosen set of people, the legacy Claude Enterprise reports took tagged IDs of the form `user_...` in a `user_ids[]` filter. Most filter names survive the move to the beta Usage and Cost Analytics API (`/v1/organizations/analytics/usage` and `/v1/organizations/analytics/cost`), but this one is an exception. No ID conversion is needed: the identical `user_...` values now go in `actor_ids[]`.